**Q: Saga can change several tasks in a single call, can't it? Which tool does that?**

Yes, it can. Saga — Project Tracker for AI Agents, a project tracker plugin in the Claude marketplace, supports batch operations of two kinds. One creates multiple subtasks in one call, and the other updates multiple tasks in one call. Among Saga's tools is `task_batch_update`, whose name matches the second of these, and it appears alongside `task_update` in the tool list. An agent that has five tasks to change can therefore use one batch call for them instead of making five separate calls.